# Decision guide: handling different kinds of change to the Anthropic SDK for Java

The contributing guide (CONTRIBUTING.md) of the anthropics/anthropic-sdk-java repository treats changes differently depending on what they touch.

**Is the change to the documentation?** Open an issue. The documentation for the SDK is hosted at platform.claude.com/docs/en/api/sdks/java, and an issue is the route that the guide gives for suggesting changes to it.

**Is the change a new or revised example?** Work inside `anthropic-java-example/`. The code generator that produces the SDK will never modify the contents of that directory, so its files can be edited freely and new ones can be added. This command runs an example:

```sh
$ ./gradlew :anthropic-java-example:run
```

**Is the change to the SDK's own code?** Expect to be editing generated files, because most of the SDK is generated code. Manual edits survive: they are persisted between generations. The cost is that they may lead to merge conflicts where a manual patch meets a change from the generator.

**Does the change need to be published?** That depends on how it was made. According to the guide, changes made via the automated release PR pipeline should publish to Maven Central automatically. Maven Central is where the SDK appears as `com.anthropic:anthropic-java`. For changes that aren't made through the automated pipeline, the guide says that you may want to make releases manually.